**Telling Claude Code which file is a mod's entry point**

After a mod's JavaScript is saved, for example as `hooks/register.js`, the mod has to say that this file is its entry point. The place for that is the `modules` array, and the file that carries the array is `hooks/hooks.json` inside the mod's directory. For code in `register.js`, the whole of that file reads:

```json
{"modules": ["./register.js"]}
```

This is a separate file from the mod's manifest, which is `.claude-plugin/plugin.json`.